Anthropic's fsi-strip-profile skill, in the investment-banking plugin of the anthropics/financial-services repository, states its top priority for a strip profile (a banking company profile) directly: "The #1 goal is MAXIMUM information density." The skill's test is that a busy executive should understand the entire company story in 30 seconds. It accordingly tells Claude to fill every quadrant of the slide to capacity.